A plugin skill in Claude Cowork, such as `/metrics-review` from the Product Management plugin, is a starting point. A user can customize it with their own practices and expertise, or save the work done in a task as a skill of their own. After a few minutes of conversation, the skill runs with the user's standards from then on. This prompt covers both options:

```
Make what we've done in this task so far into a skill, or edit the /metrics-review skill with my feedback.
```